Pandoc is used at both ends of the docx skill's redlining workflow, which appears in Anthropic's article on creating Skills for Claude. At the start it converts the Word document to markdown with tracked changes preserved:

```bash
pandoc --track-changes=all path-to-file.docx -o current.md
```

For final verification, the packed document is converted the same way and searched:

```bash
pandoc --track-changes=all reviewed-document.docx -o verification.md
grep "original phrase" verification.md  # Should NOT find it
grep "replacement phrase" verification.md  # Should find it
```

Claude also checks that no unintended changes were introduced.